The term early stopping covers a rare way that Claude Fable 5 ends a turn too soon, deep into a long session. In one form the model writes a statement of intent such as "I'll now run X" and issues no tool call. In the other it asks permission although it already has enough to proceed. Replying "continue" or "go ahead and do it end to end" suffices. A checkpoint instruction can define the proper pauses: a destructive or irreversible action, a real scope change, or input that only the user can provide.